For `mcp_toolset` in the Claude API, the prompt caching breakpoint is written on the toolset entry and takes effect on a tool inside it. The entry expands into a set of tools whose order the developer does not control. Adding `"cache_control": {"type": "ephemeral"}` to the `mcp_toolset` entry is therefore the way to mark the cache boundary, and the API applies the breakpoint to the final tool in the expanded set.